Some designs call for more than a single agent. A research assistant, for instance, could invoke a sub-agent for part of a job and have the result handed off afterward. Invoking sub-agents, handing off results and the patterns for composing agents are all supported in Claude Managed Agents under the name multi-agent orchestration.